**Anthropic Java SDK 2.33.0**

Version 2.33.0 of the Anthropic Java SDK was released on 2026-05-19. Its one feature was a client change: support for self-hosted sandboxes in Claude Managed Agents (abbreviated CMA), delivered together with sandbox helpers. Managed Agents support itself had entered the SDK earlier, in version 2.22.0 on 2026-04-08.